**Q: Do custom or mapped model IDs need their own prices on self-hosted Claude Managed Agents? We want budgets on all sessions.**

Some do. A session can't be given a budget if any of its models has no price, so a single unpriced model is enough to block it. If an ID that you added or mapped doesn't start with a known model's ID, give it a price under `pricing.models` in the server's settings file:

```yaml
pricing:
  models:
    acme-sonnet:
      input: "3"
      output: "15"
```

The `input` and `output` values are US dollars per million tokens, and each must be in quotes. `pricing.models` has no environment variable, and models that you leave out keep their default prices.